# Reading user complaints: is effort the cause on Claude Fable 5.2?

Effort is the Claude API setting that shapes the amount of thinking, the number of tool calls, the time a turn takes and the tokens used by Claude Fable 5.2. Some complaints trace back to it, and others call for a different fix.

| Complaint | Link to effort | Response |
|---|---|---|
| "It pauses before answering a simple hello." | At `high` and above, the model thinks before almost every reply. | Lower effort for basic turns that are slow or costly. |
| "The agent quit halfway." | Early stops are more likely at `low` and `medium`. | Add system prompt text telling it to finish the whole task, in new conversations only. |
| "The answers are too long." | Effort has little effect on response length. | Change length and tone through prompting. |

The first two rows pull against each other. Lowering effort is the fix for slow, simple turns, but running agentic work at `low` or `medium` raises the chance of an unfinished turn. That interplay is one reason to tune effort and prompt together.

Several other reports match known Claude Fable 5.2 behaviors and deserve their own labels in a tracker. A coding agent may copy existing code, or describe a problem and leave it in place. Long agentic turns can appear silent. A session may launch more subagents than its task requires. Agents may ask for approvals that aren't needed, or hold back routine work. A response carrying `stop_reason: "refusal"` belongs in a separate category, because that value identifies a safeguard refusal.